A Go developer who looks for a `Delete` method on organization service accounts in the Anthropic Go SDK will not find one, because the beta `ServiceAccounts` service does not include it. What the service does provide is archiving, a POST request to /v1/organizations/service_accounts/{service_account_id}/archive that returns the account as `*anthropic.BetaServiceAccount`. The method is `client.Beta.Organization.ServiceAccounts.Archive`. Below, `client` is the SDK client, `ctx` is a `context.Context` and `serviceAccountID` is the account's ID string.

```go
// body is an anthropic.BetaOrganizationServiceAccountArchiveParams
archived, err := client.Beta.Organization.ServiceAccounts.Archive(ctx, serviceAccountID, body)
```